**Uber Eats plugin for Claude: two tools, correct?**

Correct. The Uber Eats plugin's page in the Claude marketplace has two entries under its Tools heading:

- `search`
- `publish_analytics`

The listing gives these tool names without a description of either one. What it does describe is the plugin as a whole, which it says lets you search and browse restaurants and dishes near you and get food delivered to your doorstep from thousands of local and national restaurants. The page is at claude.com/marketplace/plugins/uber-eats.